The author of a desktop note-taking app lets users connect remote tools, and he has hard-coded one list of permissions to ask for on every server. Different servers expect different ones.

His app is a Model Context Protocol (MCP) client, and MCP authorization for HTTP-based transports has a strategy for choosing scopes, the named permissions a client requests. It has three tiers:

1. Request the scopes named in the `WWW-Authenticate` challenge of the server's `401 Unauthorized` response, for example `scope="mcp:tools"`.
2. If the challenge names none, request everything in `scopes_supported` from the server's Protected Resource Metadata document, the JSON that also lists the authorization servers it trusts.
3. If `scopes_supported` is missing too, leave the `scope` parameter out.

He should replace the fixed list with this lookup, so that the requested scopes come from whichever MCP server the user is connecting to.